Code reading a raw Claude Messages API stream has to tell one kind of server-sent event (SSE) from another, and the kind is stated in two places. One is inside the JSON data attached to the event, in the `type` field. The other is the SSE event name, which carries the same value. For the event that closes a stream, the name line reads `event: message_stop` and the data's `type` is `message_stop`.